# How to remove a leftover srt entry from a protected path on Windows

Anthropic Sandbox Runtime (srt) is a beta research preview whose Windows support is in alpha. Its profile grant gives the sandbox group read access to listed directories of your user profile, while exclusions (protected paths such as credential stores) are denied. One outcome of the grant needs your action: a protected path that stays readable through an access-list entry srt itself wrote.

**1. Recognise how it arose.** Either the path holds an allow from an earlier run, has since joined the exclusion list (the built-in list grew, or you added it), and its access list can no longer be written; or a directory was granted whole, something under it became an exclusion, and the directory cannot be rewritten.

**2. Find the item.** It is listed among the `unprotected` items with `protectedExclusion: true`, and the `profile_exclusion_unprotected` warning names such items first. Its `entry` field is `explicit` if the entry sits on the object itself, or `inherited` if it is a copy from a directory above that could not be taken off the object.

**3. Run the command in the item's `reason`,** as the object's owner or from an elevated prompt. For an explicit entry:

```
icacls "<path>" /remove:g "*<sandbox group SID>"
```

For an inherited copy:

```
icacls "<path>" /inheritance:e
```

**4. Close your sandbox sessions and commands, then grant again.**

```
srt-win profile grant
```

The grant is written only while none of your sessions or commands is running. If one is, the operation writes nothing and is refused (the codes are `profile_grant_blocked_by_session` and `kept_grants_in_use`), and the refusal names the processes in the way.